Step 5 of Anthropic's `k12-lesson-differentiation` skill, kept in the anthropics/k12-teacher-skills repository, is titled Output and takes place in a single turn. It has two triggers. When the teacher chose the full classroom-ready set, it runs immediately. When the teacher asked to see a quick draft in chat first, it runs in the turn in which the teacher approves that draft. The step produces one teacher-facing differentiation plan and three student tier documents.